**Remembering the workplace and tracking the work**

Two jobs are handled by skills in Anthropic's productivity plugin, and each job has its own skill. Tracking tasks is done in markdown, through a shared `TASKS.md` file, by the skill called `task-management`. Remembering workplace context is done through a system with two tiers, `CLAUDE.md` for working memory and `memory/` for deep storage, by the skill called `memory-management`. The plugin's README, in the knowledge-work-plugins repository, lists this pair as its skills.